**Starting a stopped background session fresh**

A Claude Code background session that stopped with no saved transcript can't be resumed, but it can be started over. There are two ways to do that. In agent view, which shows a row for the session, pressing `Enter` twice on that row starts it fresh. From a shell, copy the session ID shown in the "This session has no saved transcript" message and pass it to the respawn command, written as `claude respawn <id>`.